**I've heard `tiktoken` is bad for Claude, but I'm in Node and use `gpt-tokenizer`, which is a different package. That one's fine, right?**

Switching packages doesn't solve the problem. Any token estimate from `tiktoken`, `gpt-tokenizer`, or a similar tokenizer is wrong for Claude. The Claude API provides accurate counts through its `count_tokens` endpoint, `POST /v1/messages/count_tokens`.

Since you're in Node, use the Anthropic TypeScript SDK. With a `client` instance, a `model` ID and a `messages` array in scope, the call is:

```typescript
const resp = await client.messages.countTokens({model, messages});
console.log(resp.input_tokens);
```

Give `model` the same ID that you will send for inference, for example `claude-opus-5-6`, because Claude token counts are model-specific.